Granting a workload organization-admin access through federation is a job for the Claude Console. The Claude API handles only rules whose scope is `workspace:developer` or `workspace:inference`, so a rule with any other value, including `org:admin`, falls outside what it can manage. The field holding that value on a Workload Identity Federation rule is `oauth_scope`.